Render's official MCP server, which lets AI apps and agents manage Render infrastructure through natural language, is hosted by Render itself. Its address is `https://mcp.render.com/mcp`. The server supports two ways of connecting: over OAuth, or with a Render API key. In the Claude marketplace it is listed as the Render connector.